Usage figures at a design software company look low, and the administrator, Lucía, learns why: some developers signed in to Claude Code with their personal claude.ai accounts instead of the company's organization.

Login organization enforcement fits this case. With `forceLoginOrgUUID` in Claude Code managed settings, claude.ai logins are restricted to her organization in the terminal, the VS Code extension, and the Agent SDK. Versions before v2.1.212 applied the key only to terminal logins.

The key has two gaps that Lucía records for her team. It shouldn't be relied on to restrict the organization for Claude Console logins, and Claude Code doesn't check it at all for gateway sign-in. It also has a side effect: once set, sessions that authenticate with `ANTHROPIC_API_KEY`, `ANTHROPIC_AUTH_TOKEN`, or `apiKeyHelper` are blocked at startup.